To learn what kind of legal practice it is serving, Anthropic's Product Counsel plugin has Claude offer five choices: solo or small firm with no hierarchy; midsize or large firm; in-house; government, legal aid or clinic; or none of these. Whichever the user picks is written into the practice profile beneath `## Who's using this`. This is the last question in Part 0 of `cold-start-interview`, a skill of the product-legal plugin in the anthropics/claude-for-legal repository on GitHub.